The `model` field (`Model` in the C# and Go SDKs) selects the Claude model when you create an agent with Claude Managed Agents on Amazon Bedrock (beta). Its value is an inference profile ID, for example `us.anthropic.claude-sonnet-5-5` in a US region. The prefix of that ID, such as `us.`, `eu.` or `global.`, determines where the model runs.